**Will users see the model's reasoning if `thinking` blocks are shown?**

Not with this configuration. A team building on Claude Opus 5.6 may hesitate to render `thinking` blocks, expecting the model's reasoning to appear on screen. What can be made visible is narrower: a summary of each longer progress update, placed in that update's `thinking` block, while the reasoning itself remains hidden. The request setting that produces this result is `thinking: {"type": "adaptive", "display": "updates"}`, which is sent with the `thinking-display-updates-2026-08-18` beta.